Anthropic released Claude Opus 4.7 on April 16, 2026, describing it at the time as its most capable model for complex reasoning and agentic coding. The launch price was $5 / $25 USD per MTok (million tokens), the figure already charged for Claude Opus 4.6. The "most capable" description reflects April 2026, since Claude Opus 4.8 took that title when it launched on May 28, 2026. Opus 4.7 also brought an updated tokenizer and API breaking changes relative to Opus 4.6.